A sign-out request, `POST /v1/organizations/users/{user_id}/sign_out` on the Admin API (beta, Claude Enterprise), misses two kinds of OAuth token. Tokens for other organizations survive, but they can be ended by sending the request in each of those organizations with that organization's own key. The path needs no change, since a person's `id` is the same in every organization. Tokens issued to the person's account, and not to an organization, survive too, and this request has no way to end them.